**Outcomes in Claude Managed Agents: the agent, the grader and the loop**

An outcome in Claude Managed Agents is a statement of what a session's end result should look like, together with a way to measure its quality. Once a session has one, the agent works toward that target, evaluating its own work and revising until the outcome is met.

The measurement comes from a rubric, a markdown document that describes scoring criterion by criterion. No outcome can be defined without one. A rubric for a discounted cash flow (DCF) model might have a heading such as "Revenue Projections" followed by bullets like "Projects revenue for at least 5 years forward", and another heading, "Output Quality", for the shape of the delivered file.

The developer does not build the evaluator. Defining an outcome causes the harness, the system that runs the session, to provision a grader automatically. The grader checks the artifact the agent produced against the rubric. It runs in a context window of its own, which keeps the main agent's implementation choices from influencing its verdict.

After each evaluation the grader writes an explanation. That explanation either summarizes which criteria passed and which failed, or confirms that the artifact satisfies the rubric. The agent receives this feedback and uses it for the next iteration.

The number of loops is bounded by `max_iterations`, a field on the `user.define_outcome` event that defines the outcome. The field can be omitted, in which case the value is 3. The highest value it accepts is 20.

Outcomes are in beta, under the beta header `managed-agents-2026-04-01`.